The /funder-and-grant-research skill in Claude for Nonprofits, used in Claude Cowork, looks for sources of funding. Claude reviews the user's documents before asking any questions. It finds foundations, companies, agencies and individual donors that give to causes like the organization's. It also finds open grants the organization can apply for, citing each funder's website for eligibility requirements and deadline. When Claude can't confirm a deadline or a grant amount, it says so.